**Questions people ask before trying Claude Code in VS Code**

*I work in VS Code. How should I use Claude Code there?*
Use the Claude Code extension, which is the recommended way to use Claude Code in VS Code. It needs VS Code 1.94.0 or later, along with a Claude plan that includes Claude Code or, if you pay for API usage, a Claude Console account.

*Most of my files are prose. Is the extension only for programmers?*
No. Claude works with the files in your project whether you are writing code, documentation, or notes. A README, a design write-up, or a folder of personal notes is as valid a subject as a source file. Asking Claude to fix the typos in the open file is a simple first request.

*Can I check what Claude intends to do and what it changes?*
Yes. Both Claude's plans and its edits can be reviewed directly in the editor.

*Does Claude wait for my approval before each edit?*
That depends on the permission mode, the setting that decides whether Claude asks before editing. On v2.1.283 or later, conversations begin in auto mode by default, and Claude edits without asking. Switching to Manual mode lets you approve each edit first.